Mid-conversation system messages that carry tool definitions, in beta on the Claude API since September 22, 2026, support three kinds of change partway through a conversation. A developer can add a tool, change a tool's schema, or move a server tool to a newer version. None of these three changes invalidates the prompt cache when it is made this way.